**Setting the context size for a gateway's own model name**

Ingrid's company routes Claude Code through a gateway that exposes a model under the name `claude-sonnet-latest`. Claude Code does not recognize that ID, and Ingrid wants to tell it how large the context window is, meaning how many tokens a conversation can hold.

The `CLAUDE_CODE_MAX_CONTEXT_TOKENS` environment variable fits. Claude Code 2.1.325 (November 13, 2026) changed it to also set the context window of unrecognized model IDs that start with `claude-`, and a gateway's `claude-sonnet-latest` was the release's own example.

Ingrid updates to 2.1.325 or later and sets `CLAUDE_CODE_MAX_CONTEXT_TOKENS` in the environment before launching Claude Code. Her gateway's model ID is unrecognized and begins with `claude-`, so it meets both conditions and the value applies to its context window.